Priya's team runs Claude Code on Microsoft Foundry, and she wants stalled replies cut off as soon as the wire goes silent. She exported a switch that a colleague on the direct Anthropic API recommended, and nothing changed.

Claude Code has two watchdogs that abort a quiet streaming response. The event-level watchdog fires when no response events parse, and `CLAUDE_ENABLE_STREAM_WATCHDOG` controls it. The byte-level watchdog fires when no bytes arrive, and `CLAUDE_ENABLE_BYTE_WATCHDOG` controls it. For each variable, `1` forces the watchdog on and `0` forces it off.

Neither switch extends a watchdog to a connection type it doesn't cover. The byte-level watchdog doesn't run on Microsoft Foundry or Google Cloud's Agent Platform, so Priya's `1` has no effect. The event-level watchdog runs on every provider.

Her colleague should know one side effect: `CLAUDE_ENABLE_BYTE_WATCHDOG=0` also turns off the first-byte deadline, the timer for response headers that never arrive.